**Q: How can Claude quote exact passages from long articles without pulling down every page a search turns up?**

Pair web search with web fetch on the Claude API, a pattern called cite-then-fetch. Search surfaces candidate URLs, Claude inspects the snippets, picks the two or three results that look relevant, and fetches only those. Nothing has to be fetched upfront.

```json
{
  "tools": [
    { "type": "web_search_20260209", "name": "web_search" },
    { "type": "web_fetch_20260209", "name": "web_fetch" }
  ]
}
```

The pattern is useful when the answer lives in long-form content, such as articles, documentation pages or specifications, that a search snippet can't fully capture. Fetch pulls the complete page, which lets Claude cite specific passages.